**Q: Weird one. Claude Code used to run `pyright` without bothering me, and now I get a permission prompt. Same with some `ps` commands. Isn't that stuff read-only?**

The prompts are intended. Claude Code 2.1.290 (October 5, 2026) tightened the Bash tool's permission checks in two places. First, `pyright` stopped being treated as a read-only command, so the Bash tool began asking for permission before running it. Second, more forms of the `ps` command began asking for approval where they had previously run without asking. The `ps` change was described as covering more forms, not every form, so a prompt on one `ps` invocation doesn't mean that all of them prompt.